**Q: Why can't I pick "Anyone with the link" for this Claude artifact? It works for my other ones.**

Two kinds of Claude artifacts can't use "Anyone with the link." The first is an artifact that connects to other websites. The second is an artifact with an uploaded file that's still being checked or that didn't pass the check. Both kinds are also blocked from email invitations (beta), so inviting an outsider by address isn't a workaround. If neither describes your artifact and you're on a Team or Enterprise plan, the option is available only when External sharing is on or an Owner has allowed that artifact individually. An Owner or Primary Owner is the person to ask.